Before releasing a Rivet-based integration that uses Zoom's Video SDK, a developer should validate its credentials against the current Video SDK credential model. That advice comes from the Rivet SDK reference in the Zoom plugin for Claude, and it concerns how field names line up with values. What gets supplied are Video SDK credentials for whichever app type is configured, yet the constructor that receives them calls its fields `clientId` and `clientSecret`. That constructor belongs to Rivet's `videosdk` module.